# How wrapped MCP tools reach a Managed Agents session

Claude Managed Agents (beta on the Claude API and Claude Platform on AWS, header `managed-agents-2026-04-01`) can use a Model Context Protocol (MCP) server that only your network can reach. A worker process inside your self-hosted sandbox acts as the MCP client, and each server tool appears on the agent as a custom tool, meaning a tool that your own code runs. The SDK worker, `EnvironmentWorker`, exists in the Python, TypeScript, and Go SDKs.

Two parties hold the tool list. The agent carries the declarations in its `tools` array, and the worker carries the implementations. Neither side discovers tools at runtime. The worker asks the MCP server for its tools a single time, at startup, and it has no ability to add a tool to a session that is running.

A change to the server's tools therefore takes two actions:

1. Declare the tools again, either on the agent or on an idle session by updating the agent configuration.
2. Restart the worker, so that it lists the server's tools afresh.

The Anthropic SDK's client-side MCP helpers, such as `async_mcp_tool()` in Python, convert server tools into runnable tools for the worker. They preserve the names and descriptions that the server publishes, and most schemas go through untouched. Where a declaration violates a Managed Agents API rule for custom tools, the developer has to rename, trim, or inline it.

Size matters too when a server gains tools. An agent's `tools` array is capped at 256 entries. Every wrapped tool takes one entry and the built-in toolset takes one more, so an agent holding the built-in toolset and nothing but wrapped tools has room for 255 of them.